An illustrator named Noor would like to sell hats with her artwork, but she works from a small apartment. She has nowhere to stack boxes, no cash to pay for a print run in advance, and no time to answer delivery emails.

Fourthwall, whose plugin lets people make and sell custom merch inside Claude, says it takes on that work. Its Claude marketplace listing states that Fourthwall "handles the hard parts" and names five: manufacturing, fulfillment, shipping, customer support and sales tax. The listing also makes three claims about cost and stock: "No upfront costs, no inventory, no monthly fees." By Fourthwall's description, then, Noor would not hold hats in her apartment, pay before starting or carry a monthly charge, and buyers' support questions would fall to Fourthwall.